A marketing-automation startup plans to keep every integration login in one place. The list has 14 logins for MCP servers and 9 API keys for command-line tools, and the developer assumes the two kinds are counted separately.

Claude Managed Agents stores these secrets in vaults, which sessions attach through `vault_ids`. A vault holds a maximum of 20 credentials, and the limit applies across all credential types. MCP credentials, identified by `mcp_server_url`, and environment-variable credentials, identified by `secret_name`, fall under the same cap.

The startup's 14 plus 9 makes 23, which is three more than one vault can hold. The developer needs to trim the list or split the credentials over more than one vault. The vaults a session needs have to be chosen up front, because `vault_ids` is set when the session is created and cannot be set by a session update.